# True or false: Claude Models on Google Cloud (Anthropic managed)

Five statements about the Anthropic-run Claude API that is reached through a Google Cloud project, each followed by its answer.

**1. Exporting `GOOGLE_CLOUD_PROJECT` makes the `ant` CLI use this offering.**
False. The CLI uses it when the project, workspace ID, or location is set, through `--google-cloud-project`, `--google-cloud-workspace-id`, or `--google-cloud-location`, for example. `GOOGLE_CLOUD_PROJECT` isn't enough. Neither is the base URL (`--google-cloud-base-url`), nor the two together.

**2. Changing the location setting is how you keep inference in the US.**
False. `ANTHROPIC_GOOGLE_CLOUD_LOCATION` defaults to `global` and should be left that way. Location and the place where inference runs are separate matters, and US-only inference requires `inference_geo: "us"` on every request.

**3. Some routes use a base URL that contains no workspace.**
True. Routes under `/v1/organizations/`, `/v1/user_profiles`, and `/v1/compliance/` use this one:

```text
https://claude.googleapis.com/v1/projects/{project}/locations/global/claudeOrganization/invoke
```

The latest version of the SDK client (in beta) selects this URL or the workspace URL for each request, as long as you haven't set the base URL.

**4. For raw HTTP calls, you should print one access token and store it for reuse.**
False. `gcloud auth application-default print-access-token` prints a token from Application Default Credentials, Google's credential lookup, on a machine with the gcloud CLI. The token is short-lived, so generate a fresh one when needed.

**5. Claude Fable and Claude Mythos are offered on identical terms.**
False. Both come in versions 5.2, 5.1, and 5. The Fable IDs are `claude-fable-5-2`, `claude-fable-5-1`, and `claude-fable-5`. The Mythos models, `claude-mythos-5-2`, `claude-mythos-5-1`, and `claude-mythos-5`, are in limited availability.